# Choosing among the AWS routes for background compaction

Background compaction summarizes a Claude conversation in a separate Messages API request while new turns continue on the full history. It is in beta and needs `compact-2026-09-04`. Three AWS routes offer it, and the model that a team needs determines which ones qualify.

**Amazon Bedrock** supports 11 models: Claude Fable 5.1, Fable 5, Mythos 5.1, Mythos 5, Opus 5.5, Opus 5, Opus 4.8, Opus 4.7, Sonnet 5.5, Sonnet 5, and Haiku 5.5.

**Amazon Bedrock (bedrock-runtime)** supports 16: Claude Fable 5.2, Fable 5.1, Fable 5, Mythos 5.2, Mythos 5.1, Opus 5.6, Opus 5.5, Opus 5, Opus 4.8, Opus 4.7, Opus 4.6, Sonnet 5.6, Sonnet 5.5, Sonnet 5, Sonnet 4.6, and Haiku 5.5. Calls go through the InvokeModel API, with the beta placed in the body of the request.

**Claude Platform on AWS** supports 14: Claude Fable 5.2, Fable 5.1, Fable 5, Opus 5.6, Opus 5.5, Opus 5, Opus 4.8, Opus 4.7, Opus 4.6, Sonnet 5.6, Sonnet 5.5, Sonnet 5, Sonnet 4.6, and Haiku 5.5. Its list contains no Mythos model.

| Model needed | AWS routes that list it |
| --- | --- |
| Claude Mythos 5.2 | bedrock-runtime only |
| Claude Mythos 5.1 | Amazon Bedrock, bedrock-runtime |
| Claude Mythos 5 | Amazon Bedrock only |
| Claude Fable 5.2, Opus 5.6, Opus 4.6, Sonnet 5.6, or Sonnet 4.6 | bedrock-runtime, Claude Platform on AWS |
| Claude Opus 5.5, Sonnet 5.5, or Haiku 5.5 | All three |
| Claude Mythos Preview | None |

A project built on Claude Mythos Preview gets background compaction only on the Claude API.